Conversations in a family-history research assistant grow very long, and the Claude API compacts their context along the way. The developer records traces from the Anthropic SDK alone, and his token totals look low for exactly those long conversations.

His requests have no API spans, so he counts tokens from the SDK's OpenTelemetry span `anthropic.messages.create` with the kind `CLIENT`. When the API compacts a request's context, that span reports compaction tokens in two more attributes, which he must add:

```text
input  = gen_ai.usage.input_tokens  + anthropic.usage.compaction.input_tokens
output = gen_ai.usage.output_tokens + anthropic.usage.compaction.output_tokens
```

This sum applies only to requests without API spans. For a request that has them, he skips the client span and sums the `gen_ai.usage` input and output tokens on the `anthropic.model_request`, `anthropic.compaction` and `anthropic.session.outcome_evaluation` spans.